Yuki is building a transcript viewer for a tutoring agent. Halfway through some conversations, instructions appear that came from neither the student nor the agent, and her viewer mislabels them as student messages.

These are `system.message` events in Managed Agents on the Claude API. Each is a mid-conversation system message whose content is appended to the session as a `role: "system"` turn. The beta List Events endpoint returns them, and she can isolate them:

```
GET /v1/sessions/{session_id}/events?types[]=system.message
```

The `content` array is text-only, so her viewer needs no image or document handling for this event. Each block has `type: "text"` and a `text` string:

```json
{"type": "text", "text": "Move on to the fractions unit."}
```

Yuki renders these as system turns. The event's `processed_at` is optional and may be null, so she shows a time only when one exists.